Step 1 of the launch-review skill, in the product-legal plugin of Anthropic's claude-for-legal repository, collects five inputs. They are the PRD (product requirements document), a spec or design doc if it is separate, a marketing plan if one exists, the launch date, which is used to calibrate urgency, and the launch tracker ticket. If a Jira or Linear MCP (Model Context Protocol) connection is available, Claude is told to pull the ticket history as well, since earlier comments often hold context that the PRD doesn't capture.